A 400 error at session creation in Claude Managed Agents (beta) can come from the environment's network rules. If the environment uses `limited` networking and the agent declares a Model Context Protocol (MCP) server on a host that is absent from `allowed_hosts`, the session is not created. One remedy is to add the host to `allowed_hosts`. The other is to disable the host check for MCP servers by giving the networking field `allow_mcp_servers` the value `true`.